Santiago, a contractor on a museum's catalogue website, reads a bot comment listing two bugs in his change. The check is green, and he can't find a suggested fix anywhere on the page.

The repository runs the pull request review crew from anthropics/claude-quickstarts in observe mode, its default. In that mode the crew's check stays green whatever it finds. Even a run that stopped early or reached its cap passes, with a warning on the run. The crew also offers no fixes: no suggested change, no branch and no stacked pull request. Its comment still lists each finding, and Santiago can get the fixes and their tests from the run's artifact.

To have fixes offered while still observing, the team sets this:

```toml
[review]
offer_fixes = true
```